**Accounting for cost and rate limits when Claude reads from cache**

A usage dashboard that logs a single input number will undercount cached Claude API traffic. Take a 50-token question asked about an already cached 200k-token document: the full input is 200,050 tokens, of which 200,000 were read from cache, 0 were newly written and 50 followed the last breakpoint uncached. Understanding costs and rate limit usage requires all three parts. Prompt caching reports them as `cache_read_input_tokens`, `cache_creation_input_tokens` and `input_tokens` respectively, and adding them gives the total.